**Can I use `server_tool_use` to count how many pages my research agent pulled down?**

Not for fetched pages. In a Claude Managed Agents (beta) session, `usage.server_tool_use` counts server-executed tool requests for pricing purposes, and web fetch has no per-request charge. It isn't metered, so `web_fetch_requests` reads `0` even when the agent fetched pages.

```json
"server_tool_use": {
  "web_search_requests": 3,
  "web_fetch_requests": 0
}
```

Web search is handled differently. Each search is priced into the session's list cost per request, so `web_search_requests` gives a real count, three in this example. For call counts per configured tool, the Tools tab of the Inspector in the Claude Console session viewer reports them.